`Anthropic::Internal::Type::BaseModel`, the parent of every parameter and response object in the Anthropic Ruby SDK, defines equality structurally. If two API calls return the same values, comparing their responses with `==` gives true. The class also pretty-prints both instances and the classes themselves, and it adds helpers such as `#to_h`, `#deep_to_h`, `#to_json` and `#to_yaml`.

```ruby
param = Anthropic::MessageParam.new(role: "user", content: "Hello, Claude")
puts(param.to_json)
```